The servers that an MCP tunnel routes to are part of the investigation when that tunnel is compromised in Claude Enterprise. For each one, rotate the OAuth tokens and secrets that it issued. An authorization server that the tunnel routes to counts as one of these servers. Then review two sets of logs for unrecognized activity: the logs of your MCP servers, and the tunnel stack logs that the engineer saved earlier in the response.